# Decision Guide: Switching Models in Claude Code

The right way to change the model in Claude Code depends on whether the session has started and whether the choice should last.

**The session hasn't started, and the change is temporary.** Set the value at launch, where it isn't saved. Three mechanisms do this: the `--settings` flag, a flag dedicated to the key, or the key's paired environment variable exported before you run `claude`. For the `model` key, the dedicated flag is `--model` and the variable is `ANTHROPIC_MODEL`. With `--settings`, this command starts one session on Opus and leaves your default model unchanged:

```bash
claude --settings '{"model": "claude-opus-5-5"}'
```

**The session is running, and the new model should become the default.** Run `/model` and select the model. Claude Code saves that choice as your default for new sessions.

**The session is running, and the change should end with it.** Run `/model` and press `s` on the model's row. The switch applies to the current session only.

**You were about to edit `model` in a settings file mid-session.** That edit won't reach the running session, because Claude Code reads `model` once, at session start. Use `/model` instead. The same applies to `effortLevel` and `modelSettings`: change effort mid-session with `/effort`, or pass `--effort` at launch to set it for one session.

Any mid-session switch has one side effect to weigh. Each model keeps its own prompt cache, so the first request after the change re-reads the entire conversation uncached.